Which block should carry the test output when Claude is waiting on a slow tool? With async tools on the Messages API (Claude Opus 4.8 and newer models), the output belongs under the ID of the call that started the tests, `toolu_01` below. The other ID, `toolu_02`, identifies Claude's call to the wait tool, and it gets only a short note. That short block is the application's result for `wait`.

```json
[
  { "type": "tool_result", "tool_use_id": "toolu_02", "content": "A result arrived." },
  { "type": "tool_result", "tool_use_id": "toolu_01", "content": "227 passed, 1 failed: test_login" }
]
```